**Q: What does Accenture say it adds to Anthropic's commerce agent blueprint?**

Accenture points to its retail and consumer goods expertise. In its testimonial, Accenture called the blueprint "a proven starting point" that can help organizations accelerate deployment and build differentiated experiences that increase customer satisfaction, loyalty and growth. It said that by combining the blueprint with its own deep expertise in retail and consumer goods, it can help clients "move from concept to production and realize value from agentic AI faster." The blueprint is Anthropic's set of harnesses, patterns and guardrails for building shopping and merchant agents on Claude, and Anthropic lists Accenture among the solutions and ecosystem partners that customers can work with on it.